No answers from Claude are present at the moment a batch is submitted from TypeScript. What comes back is an object describing the batch: `processing_status` holds its state, and `id` is the value to keep, since `retrieve`, `results` and `cancel` on `client.messages.batches` all take it. This object is the return value of `client.messages.batches.create()` in the Message Batches API.

```typescript
// client is new Anthropic(); requests is an array of { custom_id, params }
const { id } = await client.messages.batches.create({ requests });

const batch = await client.messages.batches.retrieve(id);
console.log(batch.processing_status);
```